**`github_mcp`: the GitHub MCP server config for the Claude Agent SDK (Python)**

`github_mcp` is the Python dict that the Claude Cookbook notebook "The observability agent" (published September 12, 2025) uses to define the official GitHub MCP server. MCP (Model Context Protocol) is an open-source standard for connecting agents to external systems. The single entry, keyed `github`, launches the image `ghcr.io/github/github-mcp-server` with the `docker` command, so Docker must be running on the machine.

```python
github_mcp = {
    "github": {
        "command": "docker",
        "args": [
            "run",
            "-i",
            "--rm",
            "-e",
            "GITHUB_PERSONAL_ACCESS_TOKEN",
            "ghcr.io/github/github-mcp-server",
        ],
        "env": {"GITHUB_PERSONAL_ACCESS_TOKEN": os.environ.get("GITHUB_TOKEN")},
    }
}
```